The `description` field appears exactly once in each Agent Skill, and it is critical for Skill selection. Claude relies on it to pick the right Skill when there may be 100+ Skills available. It therefore has to hold enough detail for Claude to determine when this particular Skill should be selected. Implementation details have a different home: they belong in the rest of `SKILL.md`, the Skill's main instruction file.